**Q: Hi! I gave a contractor Claude Viewer so he could keep an eye on our batch jobs. He can't see what Claude actually answered in them, can he?**

He can. In Claude Models on Google Cloud (Anthropic managed), the IAM permission `messageBatches.get` covers two routes: `GET /v1/messages/batches/{message_batch_id}`, which reads a batch's metadata, and `GET /v1/messages/batches/{message_batch_id}/results`, which downloads its results. Claude Viewer (`roles/claude.viewer`) holds that permission, so the results are open to him along with the metadata. He can also see which batches exist, because `messageBatches.list` authorizes `GET /v1/messages/batches`. Both permissions are in all three predefined roles: `roles/claude.viewer`, `roles/claude.user`, and `roles/claude.admin`.